**Q: Does turning on Claude's advisor mean separate requests for searching, running commands and getting advice?**

One request covers all three. The advisor tool (beta header `advisor-tool-2026-03-01`) lets the executor model consult a stronger model, and in the Messages API it shares a `tools` array with server-side tools like web search and with client-side tools you define. In Python:

```python
tools = [
    {"type": "web_search_20250305", "name": "web_search", "max_uses": 5},
    {"type": "advisor_20260301", "name": "advisor", "model": "claude-opus-5-6"},
    {
        "name": "run_bash",
        "description": "Run a bash command",
        "input_schema": {
            "type": "object",
            "properties": {"command": {"type": "string"}},
        },
    },
]
```

Within the same turn, the executor can search the web, call the advisor and use `run_bash`. The plan that comes back from the advisor can inform which tool the executor picks next.